One hour is the lifetime of a Zoom chatbot token, and there is no refresh flow to extend it. To keep working after expiry, the chatbot app repeats its original request, `POST https://zoom.us/oauth/token?grant_type=client_credentials`, and uses the new token that comes back. The zoom-oauth skill of the Zoom plugin in anthropics/knowledge-work-plugins gives this rule for Client Authorization, the Zoom OAuth flow used only for chatbot message operations.